A magazine's publishing system has a dropdown where editors pick the Claude model that drafts long-form features. The developer wants a "keep writing" button for drafts that get cut off and has to know which dropdown entries can offer it.

The button maps to Resumable Messages, a beta Claude API feature (header `resumption-2026-10-08`) that continues a paused response with a resumption token. These models support it:

- Fable: `claude-fable-5-2`, `claude-fable-5-1`, `claude-fable-5`
- Mythos: `claude-mythos-5-2`, `claude-mythos-5-1`, `claude-mythos-5`
- Opus: `claude-opus-5-6`, `claude-opus-5-5`, `claude-opus-5`, `claude-opus-4-8`
- Sonnet: `claude-sonnet-5-6`, `claude-sonnet-5-5`, `claude-sonnet-5`
- Haiku: `claude-haiku-5-5`

The developer stores these fourteen IDs as an allowlist and shows the button only when the editor's chosen model is on it. An older pipeline still pinned to `claude-opus-4-8` qualifies without a model change.